Connectors that accept identity provider-issued assertions under Enterprise Managed Auth (Claude Team and Enterprise plans) should obtain signing keys through the issuer's discovery document. These assertions are JWTs signed by a customer's identity provider and presented by Claude. The connector should also run the same validation checks for every issuer. Both practices are part of building for any identity provider, although Okta is the one that works today.